**Two Python names that changed when the Claude Code SDK was renamed**

Python code written for the Claude Code SDK refers to it in two ways: by a package name at install time and by a module name in imports. The rename to the Claude Agent SDK changed both. Where a project installed `claude-code-sdk`, it now installs `claude-agent-sdk`. Where a file imported from `claude_code_sdk`, it now imports from `claude_agent_sdk`.

```python
# Before
from claude_code_sdk import query, ClaudeCodeOptions

# After
from claude_agent_sdk import query, ClaudeAgentOptions
```